**Decision guide: trace, test or extend with the Cube MCP server**

The Cube MCP (Model Context Protocol) server, offered through the Cube Software listing in the Claude marketplace, lets Claude work with a finance team's data in Cube. Three of its capabilities answer different questions, and the question decides which one to ask Claude for.

**"What makes up this figure?" Trace it.** When a number in a report needs explaining, drill down. The listing says that a user can go from any number to the transactions behind it. `get_drilldown_data` is among the server's tools. The listing files this capability under "Understand what is happening."

**"What if an assumption changed?" Test it in a copy.** The server supports scenario modeling, in which a user duplicates a scenario and tries out assumptions while the plan of record stays untouched. The tool list includes `duplicate_scenario`. This is the choice when the aim is to examine an alternative and leave the plan of record as it stands.

**"The model lacks something I need." Extend it.** Claude can add to the customer's Cube model by creating formulas, dimensions and tags. The corresponding tool names are `create_formula`, `create_dimension` and `create_tag`.

Testing and extending both sit under the listing's second heading, "Evaluate what should change," but they differ in purpose. Duplicating a scenario gives a place to vary assumptions apart from the plan of record, whereas extending the model adds a new formula, dimension or tag to it. Tracing looks backward from a figure that already exists to the transactions underneath.